**Q: We're mid-briefing on claim construction with no ruling yet. My assumption is that the `/claim-chart` skill in Anthropic's litigation-legal plugin just picks our side's reading of each disputed term. Correct?**

A: No. While claim construction briefing is underway, the skill tells Claude to chart under each side's proposed construction, so both readings appear. For every flagged term, Claude is instructed to state the construction or constructions under which the mapping works and the ones under which it fails. The approach changes once a Markman order, the court's ruling on claim construction, exists: the skill then has Claude apply that order to the chart. This instruction is part of Step 2, the claim construction check, in the skill's patent mode.